**Worked example: switching claude.ai accounts during a Remote Control session**

Dana has Claude Code open in terminal A with Remote Control connected. In terminal B on the same machine, she runs `/login` and signs in to a different claude.ai organization. Terminal A then shows:

```text
Remote Control disconnected — signed-in claude.ai account or organization changed on this machine — run /remote-control to start a session for the current account, or /login to switch back, then /remote-control
```

Claude Code prints this line when the signed-in account or organization changes outside the Claude Code session. Dana's local session in terminal A keeps running without Remote Control.

*Staying on the new organization.* Dana runs `/remote-control` in terminal A, which starts a new Remote Control session under the current account or organization. She sends a message, and a dialog titled "This session belongs to another account" appears. That turns Remote Control off again. She answers the dialog in her terminal and runs `/remote-control` once more. Had she been working in VS Code, she would have run `/remote-control` in a new conversation.

*Going back.* To return to her earlier organization, Dana would run `/login`, sign in to the previous account or organization, and then run `/remote-control`.

*A variation.* Suppose Dana had typed `/logout` in terminal B. Signing out on the machine leaves Claude Code with no saved login to renew the Remote Control connection with, so terminal A would show a different line (in Claude Code v2.1.238 or later):

```text
Remote Control disconnected — Signed out of Claude — run /login, then /remote-control
```